**`agent.mcp_tool_result` as the test of a workload authorization grant**

The `agent.mcp_tool_result` event appears in a Claude Managed Agents session's events and carries the output of an MCP server tool. It is what to look for when testing a `wag` credential (a workload authorization grant, in beta, which lets an agent authenticate as itself). Send the session a message that requires one of the server's tools, and confirm the tool call if it needs approval. Then find the event with the tool's output. If the MCP server provides logs or a dashboard, check that the call appears under the agent you expect.